The `international-expansion` skill belongs to the employment-legal plugin (the Employment Counsel Plugin) in Anthropic's claude-for-legal GitHub repository. It is a reference implementation-planning framework for international hiring. It covers four things: framing the decision between an employer of record (EOR) and a local legal entity, cross-functional triggers for tax, finance and HR, structured briefing requests for outside counsel, and a persistent gap tracker.